**`/status` network rows in Claude Code**

`/status`, run in an interactive Claude Code session, reports on network configuration. Its **Proxy** row displays the active proxy URL, and a value that Claude Code can't parse is marked as invalid and ignored. The **mTLS client cert** and **mTLS client key** rows concern the files used for mutual TLS, meaning client certificate authentication. They appear only when those files loaded. If you configured the files and a row is missing, the load failed, and the debug log from `claude --debug` holds the reason.